An issuer URL added as trusted in the wrong workspace, a mistaken tenant ID, or a workspace with no account under the admin's email address are the problems to look for when a connector won't pass its setup check in Claude. The issuer URL is the organization's unique address under which Claude signs member sign-ins. An admin on a Team or Enterprise plan should verify all three items after a failed "Test connection" during setup of Claude-issued auth, which is in beta as part of Enterprise-managed auth.